An evaluation score that jumped from 2.32 to 3.92 shows how much one line of a prompt to Claude can matter. Only the opening was restructured: a vague question about what a person should eat became a clear, direct instruction to generate a one-day meal plan for an athlete with dietary restrictions. Those numbers come from the meal plan example in Claude Academy's "Building with the Claude API" course.